**Q: Looking at the knowledge-wiki folder, I see `build_manifest.py`. Presumably I have to run that to generate the document lists before anything can be fetched?**

You don't. All five tier manifests (`core`, `quickstart`, `mini`, `standard` and `full`) ship with the knowledge-wiki quickstart folder in anthropics/claude-quickstarts, so nothing else is needed before the fetch.

`build_manifest.py` is an optional refresh from EDGAR. It rewrites the quickstart, mini, standard and full manifests, and it never touches core. Order matters if you do use it: the quickstart's skill.md says to run it before `fetch_data_room.py`, not after. For a first run on the default tier, you can skip it entirely and go straight to:

```bash
python3 fetch_data_room.py --tier=core
```